A site reliability engineer added a status monitor to his team's Claude Code plugin and keeps its definition with other settings in `config/monitors.json`. Claude Code doesn't look there on its own, because the default location is `monitors/monitors.json`.

The `experimental.monitors` key in the manifest, `.claude-plugin/plugin.json`, changes that. Its value is either a path to a `.json` file holding the monitors array or the array itself, written inline.

```json
{
  "name": "deploy-tools",
  "experimental": {
    "monitors": "./config/monitors.json"
  }
}
```

His scheduled job launches Claude Code with the `-p` flag, and plugin monitors don't start with `-p`, so he can't count on the monitor in that job. An unknown key inside a `monitors` entry stops the plugin from loading, and the shape of `experimental` fields may still change.